Everything in a commerce agent reads the system prompt, so editing the shared prompt triggers the entire eval suite in CI. Smaller edits trigger less: all cases calling a modified tool, or a modified skill's cases together with its neighbors' boundary cases, always on top of a core set of highest-traffic requests and all safety cases. This avoids full runs on each pull request, which cost too much time and money. Teams supply negative and boundary cases along with their skills, under the scheme in Anthropic's September 2026 "A guide to the anatomy of effective commerce agents."